# Briefing: Working with Very Large PDFs

**Context.** The research agent in the anthropics/claude-agent-sdk-demos repository has a pdf skill whose "PDF Processing Advanced Reference" includes performance advice for big documents.

**Main recommendations.** Three measures are listed for large PDFs. The first is to stream instead of holding the entire PDF in memory. The second is to break large files apart with `qpdf --split-pages`. The third is to handle pages individually with pypdfium2, a Python binding for PDFium.

**Page-by-page processing.** With pypdfium2, a document opened through `pdfium.PdfDocument("document.pdf")` is walked with `for i, page in enumerate(pdf):`. Inside the loop, a page can be rendered with `page.render(scale=1.5)` and saved as a JPEG with `quality=90`, or its text can be read with `page.get_text()`.

**Text extraction.** The reference warns against `pypdf.extract_text()` for very large documents. For plain text it says `pdftotext -bbox-layout` is fastest, and for tables and structured data it recommends pdfplumber.

**Chunking.** Under memory management, the reference gives a function that copies a document into smaller PDF files, ten pages each by default. The `min` call keeps the last chunk from running past the final page, and each chunk gets a fresh `PdfWriter`.

```python
def process_large_pdf(pdf_path, chunk_size=10):
    reader = PdfReader(pdf_path)
    total_pages = len(reader.pages)

    for start_idx in range(0, total_pages, chunk_size):
        end_idx = min(start_idx + chunk_size, total_pages)
        writer = PdfWriter()

        for i in range(start_idx, end_idx):
            writer.add_page(reader.pages[i])

        with open(f"chunk_{start_idx//chunk_size}.pdf", "wb") as output:
            writer.write(output)
```